**`allowManagedModsOnly` across providers**

`allowManagedModsOnly` is the managed settings option that makes Claude Code's built-in guard refuse user-installed mods, which are plugins that run code inside Claude Code. When an administrator delivers it as a file or through MDM, it works the same way on Amazon Bedrock, Google Cloud's Agent Platform, and Microsoft Foundry. That statement covers file and MDM delivery; delivery from the claude.ai admin console is subject to its own platform availability.